Support staff at a bike-sharing operator start work with Claude from Slack. One department's jobs run in Anthropic's cloud and another's run on servers the company operates itself, so a developer sketches two separate collectors for the conversation archive.

One collector is enough. These are Claude Tag sessions, and the Compliance API returns Claude Tag sessions started in Slack from its remote session endpoints whether they ran in Anthropic-managed environments or on a self-hosted runner pool:

```
/v1/compliance/apps/sessions/remote
```

In responses, the `product_surface` field that identifies the product reads `claude_tag` in both cases. Company-owned hardware does not move a Claude Tag session to the local family. The collector authenticates with a Compliance Access Key holding `read:compliance_user_data`, the organization must be on Claude Enterprise, and coverage for Claude Tag is in beta.